When a judge model applies a rubric to a Claude app's answer, there is both a score and a written reason to keep. In the `/claude-api build-eval` results format, the reason is optional and is stored as text keyed by metric id, `{metric_id: str}`, in a field named `explanation`. The score sits next to it on the same `results.jsonl` row. It may be `true` or `false`, a plain number, or a mapping from metric id to number, and its field is `grade`.